Each time Hana asks a colleague for review, she types five Claude Code commands in a row and sometimes forgets one. Merging them into one large command would cost her the ability to just lint or just test.

Command chaining, described in the command-development skill's `advanced-workflows.md` reference (plugin-dev plugin), keeps both. Individual slash commands stay simple: `/format-code` just formats, `/lint-code` just lints, `/test-all` just tests. A composition command, which the example calls a meta-command, orchestrates them:

```markdown
---
description: Prepare for code review
---

# Prepare Code Review

Running preparation sequence:

1. Format code: /format-code
2. Run linter: /lint-code
3. Run tests: /test-all
4. Generate coverage: /coverage-report
5. Create review summary: /review-summary
```

After the steps are complete, the command says it will compile the results and prepare comprehensive review materials. Hana's small commands remain available on their own.